Switching from an analysis to a data provider's platform and back again is a step that financial professionals can skip when the data comes directly into Claude. Data from Daloopa and Morningstar can be brought into the analysis itself, because Claude for Financial Services connects to both providers. The integrations that make this direct connection are called Connectors.